**Is one line in `pgbouncer.ini` enough for session mode?**

*Self-run PgBouncer in front of self-hosted Claude Managed Agents, leaving transaction mode ahead of 0.20.0. I set the global `pool_mode` and assumed that was it.*

Two things remain. First, look for an override of the mode for your database or your user, and set `pool_mode` to `session` there too. The same applies to anyone who changes the mode in a provider's settings instead of `pgbouncer.ini`.

Second, the servers have to reconnect. Because you run PgBouncer yourself, stop it with its `SHUTDOWN` command and start it again. If you only reload it, restart your servers right afterwards. Without either restart, some API requests fail and sessions can stop answering for several minutes.